Mei Lin, a high school teacher, asks Claude about her lesson planning service, and a panel with buttons and lists from that service appears in the chat. Since it sits inside Claude, she assumes Anthropic made it.

The panel is the app of an interactive connector, a connector that displays a connected service within a Claude conversation. The connector's developer provides the app and is responsible for the content it shows. Mei Lin should trust the app only as far as she trusts that developer.

To learn how closely Anthropic has reviewed the connector, she checks its verification label, which reads Verified, Community, or Custom. A Custom label means the connector was added by its address instead of from the Connectors directory, and Anthropic hasn't reviewed it.